The Admin API for Claude gained connector endpoints in beta, as Anthropic announced in the Claude changelog on December 9, 2026 under the title "Manage connector requests through the APIs." With these endpoints, admins on Claude Enterprise plans can manage connector requests and list the connectors in their organization. The beta is limited to Enterprise plans, and HIPAA organizations aren't included.